A developer using Claude Managed Agents does not have to choose between giving an agent a roster of other agents to coordinate and letting it start background workflow runs. Both can be configured on the same agent. The roster stays in place, and the phased, many-agent runs known as dynamic workflows are added within the `multiagent` object (type `multiagent_20261001`) by setting `workflows: {type: "enabled"}`.